How can a clinical operations manager tell whether the background research for a new study is good enough to build on? Anthropic's clinical-trial-protocol skill, in the healthcare plugin, includes a quality checklist for its research step that applies to every intervention, whether device, drug or biologic. At least 3-5 similar trials must be identified. The study designs must suit the type of intervention. Primary endpoint recommendations must be clear, and sample size considerations must be provided. The FDA guidance cited must be relevant to the intervention or indication. Duration recommendations must be realistic, and population criteria must be specific enough. Separate checklists add items for devices and for drugs and biologics. The manager can hold the research summary against these seven items, while remembering that the skill's output does not replace professional biostatistician review.